**My Claude batch status says ended. Where are the actual responses? I'm on the Go SDK.**

You fetch them with a separate call. For the Claude Message Batches API, the Anthropic Go SDK offers `ResultsStreaming`, which hands you the results one at a time:

```go
stream := client.Messages.Batches.ResultsStreaming(ctx, batch.ID, anthropic.MessageBatchResultsParams{})
defer stream.Close()
for stream.Next() {
    result := stream.Current()
    fmt.Println(result.CustomID)
}
if err := stream.Err(); err != nil {
    log.Fatal(err)
}
```

`stream.Next()` advances and `stream.Current()` gives the result at that point. Defer `stream.Close()` as soon as the stream is open. The call itself returns no error value, so check `stream.Err()` once the loop exits. Identify each result by `result.CustomID`, the label that you gave the request.